Hannah maintains a chat client that already shares project folders with servers and runs model requests for them. After reading that both abilities are being phased out, she considers quietly no longer announcing them at connection time while leaving the code in place.

SEP-2577, the Model Context Protocol (MCP) proposal created 2026-04-14, advises otherwise. It deprecates Roots, Sampling and Logging, but capability negotiation, in which client and server declare what they support, is unchanged during the deprecation period. Clients and servers that support the deprecated features SHOULD continue to declare the corresponding capabilities.

So Hannah's client keeps declaring `ClientCapabilities.roots` and `ClientCapabilities.sampling`, and a server that sends log messages keeps declaring `ServerCapabilities.logging`. The proposal is Final and preserved as a historical record, so she checks the current specification for later changes.